**Q: Is there a concrete example of a small prompt edit showing up in eval scores? I'm curious whether one extra sentence can move anything.**

The Claude Academy course on Claude with Amazon Bedrock works through one. Prompt v1 said "Please answer the user's question:" followed by the question, and its responses to three test questions averaged 7.66 on a grader's 1-10 quality scale. Prompt v2, shown here in Python, added one instruction after the question:

```python
prompt = f"""
Please answer the user's question:

{question}

Answer the question with ample detail
"""
```

Prompt v2 scored 8.7. The higher score suggests that adding "Answer the question with ample detail" improved the prompt's performance across those test cases.